**Could you show me a complete marketplace entry for a Claude Code plugin that just bundles skills?**

The anthropics/claude-plugins-official README has a template for a skill-bundle plugin, whose entry declares skills directly because the source repository lacks `.claude-plugin/plugin.json`:

```json
{
  "name": "example-bundle",
  "description": "Brief description of the bundled skills.",
  "author": { "name": "Author Name" },
  "category": "development",
  "source": {
    "source": "git-subdir",
    "url": "https://github.com/example-org/sdk.git",
    "path": "packages/agent-skills",
    "ref": "main",
    "sha": "<commit sha>"
  },
  "strict": false,
  "skills": [
    "./skill-a",
    "./skill-b",
    "./skill-c"
  ],
  "homepage": "https://github.com/example-org/sdk"
}
```

It has eight top-level fields: `name`, `description`, `author`, `category`, `source`, `strict`, `skills` and `homepage`. The `source` object uses `"source": "git-subdir"` together with `url`, `path`, `ref` and `sha`.